An executive assistant in Sydney had to block out a calendar for a director attending Code w/ Claude 2026 Tokyo, and needed to know when the day began, when it ended and how the talks were grouped.

The agenda gave all times in Japan Standard Time (JST). It opened with check-in and breakfast at 08:30 and finished with a closing reception that ran from 15:45 to 18:00, so the calendar block covered 08:30 to 18:00 JST.

Sessions were divided among a Founder stage, a Builder stage and workshops. Some of these overlapped, which meant the director had to choose. At 14:00, for example, the Founder stage had "Code less, query more with sub-agents and data," the Builder stage had a talk by Ilham Firdausi Putra of Pasal.id, and Anthropic's Karan Sampath led the workshop "Tool, skill, or subagent? Decomposing an agent that outgrew its prompt."